**Q: Our employees have Okta accounts and no Google identities. Do we have to create Google accounts before they can use Claude Desktop with Vertex AI?**

You don't. Claude Desktop on 3P (third-party inference) with Google Cloud's Agent Platform, formerly Vertex AI, supports Workforce Identity sign-in. Set `inferenceVertexWorkforceAudience` to your workforce-pool provider audience. Sign-in then uses your own identity provider plus a GCP STS exchange, in which the app trades the ID token for a Google Cloud access token, instead of a Google identity.

A second key, `inferenceVertexWorkforceUserProject`, names the GCP project for STS billing and quota. It defaults to the Vertex project ID, so set it only to use a different project. Both keys are strings, available since version 1.10628.0.